**Migration checklist for Claude Opus 5.5: anything to grep for in our tool-calling code?**

Search for `tool_choice`, the request parameter that governs tool calling. Claude Opus 5.5 (`claude-opus-5-5`) launched on September 22, 2026 without support for two of its types: `any` and `tool`, the ones that force tool use, each return a 400 error. Claude Fable 5.1 rejects the same two types, so a code path you already adapted for that model is a good starting point. Wherever you find either one, change the type to `auto` and pair it with strict tool use, which guarantees that tool inputs conform to your schema.